Claude 101 is a Claude Academy course intended to help with the questions beginners have about Claude, the AI assistant from Anthropic. One is what to type into the empty box that appears when Claude opens. Another concerns the terms newcomers keep hearing, namely connectors, artifacts, projects and skills, and what each of those is and does.